The Enterprise Frontier Safeguards (EFS) setup sequence for Claude Platform runs in the Claude Console and has five parts. The organization gets access to the beta first. It then adds cloud resources, meaning its storage buckets and encryption keys. Turning EFS on for a workspace is the third part. The fourth, setting a policy for new workspaces, is optional. Checking the setup closes the sequence.